In a handoff note, the cloud engineer at a wedding-planning startup wrote only "key is labeled, access granted" and a long path beginning with `projects/`. The Organization Admin now has to make Claude Platform aware of that Google Cloud KMS key.

This is the registration step for customer-managed encryption keys (CMEK). On the Data retention page of the Claude Console, she does the following:

1. Under **Encryption keys**, click **Add key** and enter a **Display name**.
2. If the dialog box asks for a provider, select **Google Cloud KMS** and click **Continue**.
3. Compare the **Organization label** in the dialog box with the label on the key.
4. Paste the full resource name into **Key resource name** and click **Add**.

The pasted value has this format:

```text
projects/<your-project-id>/locations/<region>/keyRings/<your-keyring-name>/cryptoKeys/<your-key-name>
```

Verifying the key and attaching it to a workspace are later steps.